AI Fluency for Scientists (beta) is a course on Claude Academy, built as a structured program that teaches scientists how to approach their work in an AI-fluent way. It contains 40 lessons and runs about 3 hours in total. An individual lesson takes between 2 and 7 minutes, and most of the lessons are hands-on exercises carried out in Claude. Finishing the course does not earn a completion badge.